**Holding one Claude Enterprise member to $500.00 a month**

Limiting a single member of a USD-billed Claude Enterprise organization to $500.00 per month takes three body values: `"50000"` as the amount in cents, a `user` scope with the member's tagged ID, and `"monthly"` as the period. The API key goes in a Bearer `Authorization` header. Posting that JSON with curl invokes the Claude API's beta Set Spend Limit method.

```bash
curl https://api.anthropic.com/v1/organizations/spend_limits \
  -H 'Content-Type: application/json' \
  -H 'anthropic-version: 2026-10-21' \
  -H "Authorization: Bearer $ANTHROPIC_API_KEY" \
  -d '{"amount": "50000", "scope": {"type": "user", "user_id": "user_01WxYzAbCdEfGhJkMnPqRsTu"}, "period": "monthly"}'
```